**Does Anthropic's Zoom plugin have anything on server-to-server auth with token caching?**

Yes. The Zoom plugin is a partner-built Claude plugin in Anthropic's knowledge-work-plugins GitHub repository, and its oauth skill includes an example titled "S2S OAuth with Redis Caching (Production Pattern)". S2S stands for Server-to-Server. The file lives at `partner-built/zoom-plugin/skills/oauth/examples/s2s-oauth-redis.md`.

The example describes itself as a "Production-ready Server-to-Server OAuth implementation with Redis token caching and auto-refresh middleware." That label is the example's own claim. In practice it walks through an Express app that fetches a Zoom access token, stores it in Redis, and attaches it to requests through a middleware named `tokenCheck`.